Claude for Manufacturing is a plugin kept in Anthropic's GitHub repository anthropics/claude-plugins-official. It contains twelve skills for the work a plant runs on, including quoting make-to-order jobs, writing nonconformances and 8Ds, diagnosing breakdowns and reporting the morning numbers. Its README gives the maintenance status as a reference implementation: the plugin is not actively maintained or monitored, it does not accept contributions, and it is provided AS IS, without warranty.